A minor version bump is not an absolute promise that existing code calling the Claude API from C# is unaffected. A breaking change is ordinarily signaled by a new major number, yet certain backward-incompatible changes may ship with only the minor number raised. The reason is that the Anthropic C# SDK adopts the conventions of Semantic Versioning, known as SemVer, in general rather than without exception, and its `Anthropic` package is numbered accordingly.